**The `max_iterations` field of `user.define_outcome`**

`max_iterations` is an optional integer on a `user.define_outcome` event in a deployment's `initial_events`, sent through `POST /v1/deployments` in the Claude API's beta Managed Agents. It sets the number of evaluation-to-revision cycles that run before giving up. The default is 3, and the maximum is 20.

```json
{
  "type": "user.define_outcome",
  "description": "A migration plan.",
  "rubric": {"type": "text", "content": "Lists each step in order."},
  "max_iterations": 5
}
```